A skeptical staff engineer at an insurance company keeps hearing colleagues say that AI coding agents have suddenly become much better. She has read the enthusiastic posts, remains unconvinced, and asks what would actually settle the question for her.

Andy Fang, co-founder and CTO of DoorDash, addressed this kind of doubt in Anthropic's Office Hours interview with Claude Code creator Boris Cherny. Speaking in 2026 about his experience with Claude Code, he said there had really been an inflection point with the latest models in being able "to just figure things out." He did not name a specific model version.

Fang also acknowledged why descriptions fail to persuade: "I think it's very hard to believe it until you actually force yourself to play with it." On his account, the engineer's next step is hands-on use of the tools rather than more reading.